A mobile developer, Aiko, tries to add her team's Claude Code plugin marketplace from its `beta` branch and is blocked, although the same repository works when she names no branch. The company allowlist reads `{ "source": "github", "repo": "acme-corp/*" }`.

That entry is an owner wildcard (Claude Code v2.1.223 or later), and in `strictKnownMarketplaces` it handles `ref`, the branch, tag or commit SHA, the same way exact entries do. Without a `ref`, it matches only sources that specify none. With a `ref`, it matches only that exact value. To admit both cases, her administrator lists two entries:

```json
{
  "strictKnownMarketplaces": [
    { "source": "github", "repo": "acme-corp/*" },
    { "source": "github", "repo": "acme-corp/*", "ref": "beta" }
  ]
}
```

In `blockedMarketplaces` an omitted `ref` means the opposite: the wildcard entry blocks every ref of the repositories it matches.